**Q: What does AppBridge actually do for a host, and is there sample code?**

App Bridge (also written AppBridge) is a module in the MCP Apps SDK for developers who build an MCP client and want it to host MCP Apps, the interactive HTML interfaces that Model Context Protocol servers return. It takes care of four jobs: rendering apps in sandboxed iframes, passing messages, proxying tool calls and enforcing security policy. For working code, look at the `basic-host` example in the modelcontextprotocol/ext-apps GitHub repository, which shows how to integrate the module. The other option for hosts is the `@mcp-ui/client` package of React components.